A `List<MessageParam>` seeded with one `UserMessageParam` is enough to begin a multi-turn Claude conversation in the Anthropic C# SDK. Once the first `client.Messages.Create` returns, three entries are appended in order: the assistant reply, the next user message, and a `SystemMessageParam` with a new system instruction. The same list is then sent as `Messages` in the second request.

```csharp
List<MessageParam> messages = [new UserMessageParam { Content = "Review process() in utils.py." }];
var first = await client.Messages.Create(new MessageCreateParams
{
    Model = "claude-opus-5-6", MaxTokens = 1024, System = "You are a code reviewer.", Messages = messages,
});

messages.Add(new AssistantMessageParam { Content = first.Content.Select(b => new ContentBlockParam(b.Json)).ToList() });
messages.Add(new UserMessageParam { Content = "Now review the calling code." });
messages.Add(new SystemMessageParam { Content = "From now on, include type annotations." });

var second = await client.Messages.Create(new MessageCreateParams
{
    Model = "claude-opus-5-6", MaxTokens = 1024, System = "You are a code reviewer.", Messages = messages,
});
```